**Does Claude Code send anything besides invoke calls to a Bedrock-format gateway?**

I built our gateway for the Amazon Bedrock format expecting only `/model/{model}/...` traffic from Claude Code. Are there other requests to plan for?

Yes, there are two more kinds, both about inference profiles. An LLM gateway in the Amazon Bedrock format (selected with `ANTHROPIC_BEDROCK_BASE_URL` and `CLAUDE_CODE_USE_BEDROCK=1`) also receives these:

```
GET /inference-profiles?type=SYSTEM_DEFINED
GET /inference-profiles/{profile}
```

The first comes with the Bedrock format in general. The second, a lookup of one profile, is conditional: Claude Code makes it when the configured model is an inference profile.